**Question:** Opus 5.5 default effort?

**Answer:** Medium. Claude Opus 5.5 uses medium as its default effort level. Effort is a setting you can tune per request or per turn on the Claude API, and it is one of the levers for reducing latency.

The Claude Cookbook guide "Latency Optimization on the Claude API" (published November 2, 2026) picks exactly this pairing, Opus 5.5 at medium effort, as its baseline configuration. It runs that baseline with a simple agent loop and no latency levers, and every later optimization has to beat the baseline's waits while keeping accuracy at 95% or better.